`sessions().delete(...)`, reached through `client.beta()`, is the Anthropic Java SDK call that deletes a session in Claude Managed Agents (beta). A session is created from an existing agent and an environment, and `session.id()` returns the identifier that the delete call takes. Environments have a separate method, `client.beta().environments().delete(...)`, which works only if no sessions reference the environment.

```java
client.beta().sessions().delete(session.id());
```